**Suppose we switch from Anthropic-hosted Microsoft Foundry to Claude on Google Cloud, the Google managed flavor. Would we need to re-pick models to keep threshold compaction?**

No. Claude Models on Google Cloud (Google managed) and Microsoft Foundry (hosted on Anthropic) have an identical list for this feature, in beta on the Messages API:

- Claude Fable 5.2, 5.1 and 5
- Claude Mythos 5.2, 5.1 and 5
- Claude Opus 5.6, 5.5, 5, 4.8, 4.7 and 4.6
- Claude Sonnet 5.6, 5.5, 5 and 4.6
- Claude Haiku 5.5

Any of these 17 models stays listed for threshold compaction, the automatic summarizing of older context at a token threshold, after the move. Microsoft Foundry (hosted on Azure) is different and lists only seven of them.